**Is there a field on Claude Code's telemetry events that points to the exact message in the local transcript file?**

Yes, `message.uuid`. It's the UUID of the message as persisted in the session transcript, the `~/.claude/projects/*/*.jsonl` files. Claude Code puts it on these OpenTelemetry events:

* `assistant_response`
* `api_response_body`, on Claude Code v2.1.274 or later
* `user_prompt`, except for command dispatches, which can produce zero or many messages

On `api_response_body`, and on an `assistant_response` event that has no `tool_use_id`, the value identifies the response's final transcript entry, the one that the next turn's `parentUuid` chains from. The transcript format is internal to Claude Code and changes between versions, so a join on this field can break on any release.